**Libraries, proxies, and gateways under the prefix check**

The prefix check on Claude Platform compares the `system`, `tools`, and earlier messages before each thinking block sent back to a model with preserved thinking. Append-only code, which only adds messages at the end and leaves the rest unchanged, needs no changes only if nothing rewrites its requests on the way. When requests pass through a library, proxy, or gateway, the developer should compare what that layer sends with what their own code sent.